An attorney supervising eight students in a family law clinic cannot sit in on every interview. He wants sensitive matters, such as a client describing a violent partner, marked for his attention in the write-up.

Step 6 of the client-intake skill (`/legal-clinic:client-intake`) in Anthropic's claude-for-legal legal-clinic plugin is the supervision flag check. It reads the supervision style and flag triggers from `~/.claude/plugins/config/claude-for-legal/legal-clinic/CLAUDE.md`. Two conditions must both hold before Claude notes a flag. The configuration must enable a formal queue or configurable flags, and a trigger must be present in the intake. Example triggers are a deadline mentioned, a domestic violence indicator, or immigration status at issue.

The summary's Supervision flags section then lists which flags fired and why. If his clinic uses a formal queue, the summary is marked "QUEUED for [professor]."